**Q: I only ever chat with Claude inside Poe. I want that account gone. Do I ask Anthropic to delete it?**

Ask the company that runs the service, which for Poe is Quora. When you access Claude through a third-party service, such as Quora's Poe or Slack, the account deletion request has to go through that third-party service provider. Someone who reaches Claude through Slack is in the same position as you and would make the request through that provider. The "Delete Account" button that Anthropic offers under Settings > Account is the route for its own consumer products, such as Claude Free, Pro and Max.